**Questions and answers about Noibu in the Claude plugin marketplace**

*Is the Noibu plugin only for analyzing data?*

Its marketplace listing says it does more. The wording is: "Go beyond analysis: surface what's costing you revenue, take action across your stack, build workflows to automate work end-to-end." That sentence makes three claims, covering the discovery of what costs a store revenue, action across the user's stack, and end-to-end automation through workflows that the user builds.

*Who is it meant for?*

The plugin is built for ecommerce. Its listing addresses people who have a store, referring to "your store's" data.

*Which data does Claude get access to, and by what route?*

Claude is connected directly to the store's session, error, and conversion data. That connection runs through Noibu.

*Does the plugin connect Claude to anything besides store data?*

Yes. Marketing, support, and commerce platforms form a second group of connections alongside the session, error, and conversion data. According to the listing, these platforms are the ones that put insight into motion.

*What problem does the plugin claim to address?*

The listing points to a gap between customer experience and revenue and says that the Noibu plugin bridges it. The stated means is the pair of connections: Claude is linked to the store's data through Noibu, and it is also linked to the marketing, support, and commerce platforms.